**Q: I run experiments at the bench all day and have never really used an AI tool. I assume Claude Academy's science course is meant for computational people?**

A: It includes bench scientists too. AI Fluency for Scientists (beta) on Claude Academy is written for working scientists in the life sciences, whether their work is bench, computational or clinical. No AI experience is needed, so never having used an AI tool does not rule you out. The lessons are short, each taking 2 to 7 minutes, and most are hands-on exercises that you carry out in Claude. One lesson, for instance, has you open claude.ai, paste in a prompt and see what comes back.